**We pin only the intermediate certificate, so we're fine, right?**

*I assumed the Claude certificate change only hurts people who pin the leaf. Our app pins one level up.*

Intermediate pins need to go too. Anthropic's guidance is to remove any leaf or intermediate certificate pins, because the certificates for three hosts are changing to P-384 keys: `api.anthropic.com`, `platform.claude.com`, and `claude.ai`.

Most clients need no changes for the switch. Even so, confirm now that your client, or the proxy in front of it, supports P-384. One way is to request `https://code.claude.com/docs`, which uses P-384, through the same client, proxy, and TLS settings that carry your Claude traffic.